**Q: Where's the setting that lets my Managed Agents agent call custom tools from a Python script? I've been hunting for it all afternoon.**

You won't find one, because that capability, programmatic tool calling, is not available in Managed Agents. The feature lets Claude write code that calls your tools inside a code execution container, without a model round trip for each call. The only API listed as offering it is the Messages API. To use it, send `/v1/messages` requests with the code execution tool at version `code_execution_20260120` or later and pick a supported model. The Messages API offers the feature on the Claude API, Claude Platform on AWS, Claude Models on Google Cloud (Anthropic managed), and Microsoft Foundry (hosted on Anthropic), with model lists that vary by platform.